**My endpoint is up for Inference hooks, yet I've got no signature to validate. Aren't these requests always signed?**

Signing begins only after your Claude Enterprise organization generates its signing secret, so check whether that step has been done. From that point on, each HTTPS `POST` that Anthropic sends to your AI security server (the service that returns allow or deny verdicts on governed prompts) is signed according to the Standard Webhooks specification, published at https://www.standardwebhooks.com/.

The signature is what lets your server verify that a request came from Anthropic. Generate the secret first, then have the server check incoming requests as Standard Webhooks describes.